An IP allowlist entry names the addresses allowed to make covered requests to a Claude Platform or Claude Enterprise organization under the beta IP allowlisting feature. It takes one of two forms. The first is a single IPv4 or IPv6 address, like `203.0.113.5`. The second is a CIDR range, a block of addresses written with a prefix length, like `203.0.113.0/24` or `2001:db8::/32`. Ranges have a breadth limit: `/8` for IPv4 and `/32` for IPv6.